**Which field answers which token question in Claude API usage data**

To see how much Claude wrote, read `output_tokens`. To see how much fresh input was sent, prompts and system messages included, read `uncached_input_tokens`. Caching activity is split in two: tokens stored for later reuse fall under `cache_creation`, while tokens that were cached earlier and used again are counted in `cache_read_input_tokens`. These four fields are the key metrics returned by the Messages Usage API of the Usage & Cost Admin API.